**I went hunting for a `permissionPolicy` setter while writing a Managed Agents agent in Java. I want the auto policy as the default for the agent toolset. What am I missing?**

The setter is nested inside the toolset's default configuration. On the `BetaManagedAgentsAgentToolset20260401Params` builder, `.defaultConfig(...)` takes a `BetaManagedAgentsAgentToolsetDefaultConfigParams`, and that object's builder has `.permissionPolicy(...)`. Hand it an empty-built `BetaManagedAgentsAutoPolicy` to make the auto policy the toolset's default permission policy:

```java
.addTool(BetaManagedAgentsAgentToolset20260401Params.builder()
    .defaultConfig(BetaManagedAgentsAgentToolsetDefaultConfigParams.builder()
        .permissionPolicy(BetaManagedAgentsAutoPolicy.builder().build())
        .build())
    .build())
```

That `addTool` call goes on `AgentCreateParams.builder()`, whose result you pass to `client.beta().agents().create(...)`.